How a custom Agent Skill arrived, when it arrived and how the organization handles data all affect whether the Skill receives an automated security check. Arrival through the Claude API's Skills API at `/v1/skills`, from the Claude Console or otherwise, means no check. Presence in the organization before the feature was switched on also means no check. Configurations such as HIPAA readiness, zero data retention (ZDR) or customer-managed encryption keys (CMEK) put the organization outside the feature. These are the exclusions of Skill content scanning, which Claude Enterprise organizations can turn on for claude.ai and Claude Cowork.